Four words that begin with D structure the AI Fluency courses on Claude Academy: delegation, description, discernment, and diligence. Students meet them in AI Fluency for students, where they are applied to student life, and faculty work with them in AI Fluency for educators. Taken together, these four parts are called the 4D AI Fluency framework, or the 4D framework for short.